# Design note: what admins can and can't see or stop with Claude artifact apps

Installing artifacts as apps is in beta on Claude Team and Enterprise plans, controlled by the organization settings Install as app, App permissions, and Full access to the computer. This note records the boundaries of logging and enforcement.

**Logging.** The Compliance API records two things about an installed app, both as artifact views: opening the app, and access checks. It has no record of installs, of how a user answered a permission request, of what the app does on the computer, or of changes to the three settings.

**Data retention and eligibility.** Zero data retention (ZDR) does not extend to these apps, whether it is organization-wide or for Claude Code. An organization with organization-wide ZDR or customer-managed encryption keys (CMEK) starts with the three settings off, as some K-12 organizations do. With a HIPAA-ready configuration or a hybrid deployment, the settings can't be turned on at all.

**Shutdown.** Switching a setting off closes open apps and stops programs they launched, with known gaps. A computer that is offline can hold on to the last organization setting it received. A launched program can survive if it separated itself from the app, or when the user selects a different organization. Restricting sign-in to listed organizations through `forceLoginOrgUUID` leaves earlier installs able to open.

**Users in several organizations.** If an app is owned by another of the user's organizations, it can't get app permissions or full access until the user selects that organization and installs the app again. App permissions that were allowed earlier can persist until the app's next version.